**We rolled out Cowork last month. How can I tell whether people picked it up?**

Open Analytics > Cowork, the page of Claude Team and Enterprise usage analytics that reports Claude Cowork activity across your organization. It gives you Cowork sessions per day, the percentage of users with one or more Cowork sessions, and daily, weekly and monthly active Cowork users. The percentage figure shows how widely Cowork has spread, while sessions per day show how much it is being used. Team plan Owners and Primary Owners can view these analytics, as can Enterprise Owners, Primary Owners and Admins.